`jwks` and `poll_status` are nested objects in a Claude API federation issuer, the beta `BetaFederationIssuer` record of an external OIDC identity provider. In the example response of the Archive Federation Issuer endpoint, `jwks` has `type` `"discovery"` with `ca_cert_pem` and `discovery_base`, while `poll_status` holds `consecutive_failures`, `last_fetched_at` and `next_poll_at`.

```json
{
  "jwks": {
    "type": "discovery",
    "ca_cert_pem": "ca_cert_pem",
    "discovery_base": "discovery_base"
  },
  "poll_status": {
    "consecutive_failures": 0,
    "last_fetched_at": "2019-12-27T18:11:19.117Z",
    "next_poll_at": "2019-12-27T18:11:19.117Z"
  }
}
```